How many tokens will this prompt take up on the model my application calls? A characters-per-token average answers that only roughly, since the ratio shifts with the Claude model and the language of the text. A count taken on an earlier model also won't match Claude 4.7 or later models, or Claude Mythos Preview, which use a newer tokenizer. For the exact number of tokens (a language model's smallest units), a developer uses token counting and specifies the model planned for the application.